Expanding or collapsing an app, opening a URL and showing a notification are three interface tasks that the Zoom Apps SDK (`@zoom/appssdk`) handles with one method apiece. Both size changes go through `expandApp({ action })`, whose value is `'expand'` or `'collapse'`. A web address is passed to `openUrl({ url })`, and a notice is built with `showNotification({ title, message, type })`. The SDK reference in the Zoom plugin for Claude groups them as the UI APIs.

```javascript
await zoomSdk.expandApp({ action: 'collapse' });
await zoomSdk.showNotification({ title: 'Alert', message: 'Something happened!', type: 'info' });
```